**Worked example: moving a one-letter answer from Claude Opus 4.5 to Claude Opus 5.6**

A Python quiz grader called `claude-opus-4-5-20251101` through the Claude Messages API with a prefill, an `assistant` message placed last in `messages`. The prefill was `The answer is (`, and `max_tokens` was `1`. Claude Opus 5.6 returns a 400 error for a prefill, so the request needs four changes.

1. Switch the model and delete the `assistant` message.
2. Use the system prompt (the `system` field) to ask for only the answer's letter.
3. Raise `max_tokens` so that the whole response fits.
4. Read the letter from the `text` block, and stop joining it to the prefill.

```python
import anthropic

message = anthropic.Anthropic().messages.create(
    model="claude-opus-5-6",
    max_tokens=1024,
    system="Reply with only the letter of the correct answer.",
    messages=[
        {
            "role": "user",
            "content": "What is Latin for ant? (A) Apoidea, (B) Rhopalocera, (C) Formicidae",
        },
    ],
)
letter = next(block.text for block in message.content if block.type == "text").strip()
if letter not in ("A", "B", "C"):
    raise ValueError(f"Unexpected answer: {letter}")
```

Step 3 matters even though the answer is one character. Thinking is always on for Claude Opus 5.6, and on models where thinking is always on or on by default, thinking tokens count toward `max_tokens`. The value `1024` is an example, and it should be set high enough for the task at hand.

Thinking also explains how the code reads the result. A `thinking` block can come before the `text` block, so the code picks the block by its type instead of taking the first item in `content`.

The final check exists because a system prompt instruction, unlike a prefill, doesn't guarantee how the response begins.